**`stopReason` in Claude Code hook output**

`stopReason` is the message that Claude Code shows the user when a hook sets `continue` to `false` in its JSON output. It has no default value. A hook stops the current turn and explains why by printing an object like this:

```json
{ "continue": false, "stopReason": "Build failed, fix errors before continuing" }
```

The message stays in the conversation, so Claude sees it if the conversation continues.